Getting a user into an embedded Zoom meeting on a web page ends with `await client.join({ signature, sdkKey, meetingNumber, userName, password, userEmail })`, and three steps precede it. First comes `ZoomMtgEmbedded.createClient()`, which should run once and not on every render. Second, the page's container element is retrieved. Third, `await client.init()` receives that element as `zoomAppRoot`, along with any other options. Failures are caught in a try/catch block. The partner-built Zoom plugin in Anthropic's knowledge-work-plugins repository presents this sequence as the complete initialization flow for Zoom Meeting SDK Web Component View.